**Building error handling for service account role updates. Any error code specific to this call, and where do I read it?**

One code is listed for the Claude API's Update Service Account Workspace Member endpoint: `sandbox_egress_restricted`, returned with HTTP status 403. You read it from `error.details.error_code` in the response body, so check that field instead of relying on the status alone.

Your handler should also cover the general HTTP errors, which any API method can return. Two cases particular to `POST /v1/organizations/workspaces/{workspace_id}/service_accounts/{service_account_id}` are worth planning for too: an archived workspace yields a 400, and an archived service account is rejected.